To know that AWS credentials are usable ahead of a first Claude request on Amazon Bedrock's `bedrock-runtime` endpoint, a developer runs one check. It presumes an existing AWS account with programmatic access, an AWS CLI no older than `2.13.23`, and credentials taken from the AWS configure command or from the dashboard's **Command line or programmatic access** window. The verifying command is this one:

```bash
aws sts get-caller-identity
```